**Got a 400 with `external_key_in_workspace_policy` while deleting an external key. Did I break something, or is this an expected error?**

It's a documented error of the Claude API's Delete External Key endpoint, `DELETE /v1/organizations/external_keys/{external_key_id}`, in the beta organization API. The code `external_key_in_workspace_policy` comes back with HTTP status 400, and you read it from `error.details.error_code` in the response body.

Keep in mind the endpoint's rule that a delete is rejected whenever any workspace still references the external key config, so it is worth checking your workspaces for references to it. The endpoint's other specific code is `sandbox_egress_restricted` (HTTP 403), and the general HTTP errors are possible as well.